A platform engineer at a call-center coaching product follows setup notes from a teammate, but two things the notes mention aren't on his Claude Console screens: a place to manage keys, and a button on the **Programs** page.

His company offers Enterprise Frontier Safeguards (EFS) to its customers, and each missing control has its own check.

For **Encryption keys**, he confirms that he has the Organization Admin role and that **Organization** is selected on the **Data retention** page. If the control is still missing a day after the company got access to EFS, he asks the Anthropic account team or contacts Anthropic support at https://support.claude.com/en/articles/9015913-how-to-get-support.

For **Configure** on the **Programs** page, the fix is to check the company's access to EFS.